Employees being unsure how or when to use new AI tools was the leading pain point for small business owners, even though 81% of them said they were open to such tools. Both findings come from a survey Anthropic carried out among owners before it launched Claude for Small Business, its Claude Cowork plugin for back-office work, and both were published by Lina Ochman, Head of U.S. SMB at Anthropic, on September 10, 2026.